**Q: I assumed Anthropic's Compliance API only lets you list review notices, with no way to fetch a single one. Am I wrong?**

You are: the beta Compliance API on the Claude Platform has an endpoint for exactly that. Get Review Notice reads one review notice, meaning one of Anthropic's notices to an organization. Put the notice's identifier in the path where `{notice_id}` appears:

```
GET /v1/compliance/review/notices/{notice_id}
```

The listing you had in mind is List Review Notices, `GET /v1/compliance/review/notices`, which returns Anthropic's notices to the organizations that the API key can reach, newest first by default.